**Code review: sending a self-paid request with the Python SDK under Linked billing**

The team's product uses Linked billing, a beta Claude API feature that bills requests to a customer's Claude organization through a linked user profile. The product keeps one user profile per person. This change, written with the Anthropic Python SDK, sends a request that the team itself pays for:

```python
client = anthropic.Anthropic()

message = client.beta.messages.create(
    model="claude-opus-5-6",
    max_tokens=1024,
    messages=[{"role": "user", "content": "Hello, Claude"}],
    betas=["user-profiles-billing-2026-10-01"],
    user_profile_id="uprof_01HV9Z",
    billing_policy={"type": "billing_policy", "bill_to": "self"},
)
```

**On the profile ID.** Here `uprof_01HV9Z` is the person's own profile. That is acceptable, because `bill_to` is `"self"` and requests that we pay for can go on using a personal profile ID. The beta header is required since `billing_policy` is present.

**On the planned customer-paid path.** The author intends to reuse this call with `bill_to: "user_profile"`. Changing that value alone is not enough. When the customer pays, `user_profile_id` has to be the ID of the customer's linked organization profile, so the ID should be chosen according to the payer.

**On identifying the person.** The author asked about passing the user's email once the organization's profile replaces the personal one. Please send an opaque ID in `metadata.user_id` instead. Email addresses, names, and phone numbers are never sent there.

**On logging.** The returned `message` will not reveal who paid, and no response does. Before the customer-paid path merges, add a log entry of our own for each request sent with `bill_to: "user_profile"`.